Following a move to Claude Opus 4.7, the developer of a sheet-music cataloguing tool notices that token usage per scanned page has climbed, though the prompts and scans are unchanged. She searches her code for a switch she might have flipped and finds none.

One cause to check is high-resolution image input, which arrived with Claude Opus 4.7 on April 16, 2026. It raised the maximum image resolution on the long edge from 1,568 to 2,576 pixels, to improve performance on computer use, screenshot understanding, and document analysis. Support was automatic and required no beta header, which explains why she has no setting to find.

The feature came with a warning: images might use up to approximately 3x more image tokens on Claude Opus 4.7 than on prior models. She updates her per-page token estimates with that figure in mind.